**Q: I'm reading through the Claude for Manufacturing plugin for the first time. What does it consider the most likely thing to make its numbers wrong?**

Time. The `onboarding` skill's reference file `time-config.md`, in the anthropics/claude-plugins-official GitHub repository, names two issues as the highest-risk correctness problems in the plugin: aligning timestamps across different systems, and defining where shift boundaries fall. Both get established in one place only, which is the time interview and offset self-check that the file lays out. The interview asks about each system's clock and each site's shifts, and the self-check tests the declared clocks against real data. The answers are written into the source clock table under `## Plant context` and into the site blocks, following `config-profile.md`.